**Filling empty alert fields in the Go MCP weather server**

An alert with a blank severity or description still gets readable output from the Model Context Protocol (MCP) tutorial's Go weather server, because Go's `cmp.Or` substitutes default text for any empty value:

```go
event := cmp.Or(props.Event, "Unknown")
areaDesc := cmp.Or(props.AreaDesc, "Unknown")
severity := cmp.Or(props.Severity, "Unknown")
description := cmp.Or(props.Description, "No description available")
instruction := cmp.Or(props.Instruction, "No specific instructions provided")
```

The alerts come from `https://api.weather.gov/alerts/active/area/{state}`, where the two-letter US state code has been uppercased first, so `ca` becomes `CA`. Fetching and formatting these alerts is the job of the `get_alerts` tool.